**The productivity plugin's visual dashboard**

The visual dashboard in Anthropic's productivity plugin is a local HTML file. It offers two views: a board view of the user's tasks, and a live view of what Claude knows about the user's workplace. The plugin's README, in the knowledge-work-plugins repository, says edits can be made from the board or from the file, and that the two stay in sync.